**Getting a Zoom transcript in real time or after the meeting**

For a transcript in real time, a Zoom integration uses RTMS. For summaries and transcripts once the meeting is over, it uses the Zoom REST API. The meeting-sdk reference of the Zoom plugin for Claude, in the `anthropics/knowledge-work-plugins` repository, makes this split and points to related entries named `rtms` and `zoom-rest-api`. The redirection is needed because an app embedding a meeting cannot obtain transcripts from the Zoom Meeting SDK itself.